**Q: Two Intuit QuickBooks problems: my customer search fails with `query`, and the payables aging summary shows a negative overdue total. Fixes?**

Both appear in the connector notes of Anthropic's small-business plugin. For the search, `qbo_contact_search_customer` takes the parameter `customer_name`, not `query`.

The negative figure comes from `qbo_accounting_get_ap_aging_summary`, the accounts payable aging summary. It nets vendor credits into the buckets and reports negative overdue totals with any books. The notes say to read `qbo_accounting_get_ap_aging_detail` instead, leave `transaction_type` unset, and sort the rows into buckets from there. The plugin's `quickbooks-report-traps.md` lists this as Trap 6.